A management consultant builds client presentations in PowerPoint most days and wants Claude to help with that work, without having to spell out which tool should handle each job. The Auxi plugin in the Claude marketplace is made for working on PowerPoint presentations through auxi. It comes in two parts. One is the auxi connector, and the other is a skill that teaches Claude which auxi tool answers which request. With the skill in place, a request about a presentation can be matched to the auxi tool that handles it. The consultant gets both parts together from the plugin's marketplace listing, which has an "Add to Claude" button. For most of the tools, the auxi add-in must also be running in PowerPoint.